**I pull a shared folder into my Agent SDK session as an extra directory. Its subagents load at startup, but my edits to them are ignored. Why?**

Added directories are loaded but not watched. Claude Code reads `.claude/agents/` from any directory you add through the Claude Agent SDK's `add_dirs` option (Python) or `additionalDirectories` option (TypeScript), or through the CLI's `--add-dir` or `/add-dir`. Since it doesn't monitor those locations, a new or edited agent file there takes effect only after a session restart.

The pickup within a few seconds that you may be used to applies to the watched directories, `~/.claude/agents/` and `.claude/agents/`. Restart the session whenever you change an agent file in the shared folder.